**Q: Our OpenTelemetry data from Claude Desktop would be easier to read with session titles. Is there an event for that, and why might the title text be missing?**

There is one. Claude Desktop v1.44121.1 (2026-09-02) added conversation titles to the OpenTelemetry export for third-party (3P) deployments. The `desktop_session_title_set` event carries the title of each Cowork and Code session, plus the Claude Code session ID that you can join on.

Two settings control what you receive. The event is sent when `otlpDesktopLogLevel` is `info` or lower. The title text is included only when `otlpContentCapture` includes `userPrompts`. If events arrive without titles, check `otlpContentCapture`; if no events arrive, check the log level.